A doctoral student in physics spends her mornings hunting for pre-prints, the research papers posted to arXiv, and she would like Claude to search for them and read their complete text with her. Snippets are not enough for her work, because the details she needs often sit deep in a paper.

The Claude marketplace has a listing that fits this goal: alphaXiv. Its one-line description reads "Fast search and full-text access over arXiv pre-prints," which covers both halves of her problem, finding papers and getting at their full contents.

To set it up, she goes to claude.com/marketplace/plugins/alphaxiv and selects "Add to Claude," a link that opens in a new tab.